Before committing to any setup work, the lead developer of an interior-design suggestion app wants to know what visibility into Claude requests she could get. She has heard there are two approaches and cannot tell which one would capture what she needs, or what the output would look like.

Claude Platform supports OpenTelemetry, a standard for trace data, in two forms: SDK tracing and API tracing. The overview page compares what each one covers, which makes it the place to settle her choice. It also has example traces, so she can see the output ahead of time, plus content modes and limits, and the token counting rules she would need for interpreting token figures.

```bash
curl https://platform.claude.com/docs/en/manage-claude/opentelemetry.md
```

The `.md` ending makes the request return Markdown.